**I run a small support team and I'm new to all this. What does Anthropic say Claude would actually improve for us?**

Three benefits appear on Anthropic's customer support solutions page. The first is speed: helping customers faster through intelligent conversation routing. The second is reach: delivering personalized responses in any language, across any channel. The third is efficiency: cutting resolution times and support costs while increasing customer satisfaction. Anthropic states these as benefits of Claude for support teams and attaches no percentages or other measured figures to the three items, so they are claims about the direction of improvement and not benchmarked results.